A cloud engineer's company runs on AWS, with access roles and logging already set up there. He wants to add a coding agent without building a second system for identity.

Claude Code has four deployment routes: Anthropic Cloud (SaaS), Amazon Bedrock, Gemini Enterprise Agent Platform and Microsoft Foundry. Deployments through Amazon Bedrock, Gemini Enterprise Agent Platform or Microsoft Foundry integrate with existing IAM (identity and access management) configurations. On AWS there is also CloudTrail logging, so Amazon Bedrock matches the setup he already has.

If he later asks about network isolation, Anthropic's answer is conditional: VPC isolation and private endpoints may be available through the cloud provider.